The Twelve Data connector for Claude takes market data requests written in plain English. According to its Claude marketplace listing, the user describes what they need and the connector handles three steps automatically: it selects the right endpoint, builds the parameters and returns clean results. The listing sums this up with the phrase "ask in plain English, no API knowledge needed."